**Q: One of our engineers can use @Claude in our Slack channels just fine, but it won't work for her in a direct message. Why would a DM be different?**

In Claude Tag, a one-to-one DM with Claude runs on the user's own claude.ai account, so that account needs a qualifying seat. Two things qualify: a seat that includes Claude Code, or, on the Enterprise plan only, Cowork access on a **Standard** seat or on a usage-based **Chat** seat. Channels work differently. Mentioning `@Claude` in a channel doesn't depend on the sender's seat at all, which explains why your engineer gets answers there and not in her DM. Check which seat she holds and whether it meets one of those two conditions.